**How the hillclimb report builder takes means**

The hillclimb report builder, which produces `report.html` in the `claude-api` skill's eval tooling, averages in two stages. It first takes a mean for each case over that case's status-ok reps (repetitions whose status is ok), and then takes the mean over cases. A custom results page, an extra HTML view built beside the report, uses the same method so that its numbers agree with `report.html`.